**Session budgets compared with task budgets**

Session budgets belong to Claude Managed Agents (beta). They are hard caps on a single session, denominated in US dollars and written in cents, and the platform enforces them. Task budgets are a separate feature of the Messages API: they are counted in tokens, they are advisory, and the model uses them to regulate itself within one agentic loop. The Messages API does not offer session budgets, so task budgets are the feature to use there.